**Getting an edit made instead of proposed**

"Change this function" states the action to be carried out, while "Can you suggest changes?" does not. A user who wanted implementation but received only suggestions should therefore name the action explicitly in the prompt. The contrast between those two wordings is the remedy that Anthropic gives in the troubleshooting list of "Best practices for prompt engineering for 2026," its prompting guide from November 10, 2025.